**Does Picsart Media Studio only work with pictures already sitting in Picsart Drive? My photo is on my laptop.**

No, Picsart Drive is only one of two routes. Picsart Media Studio, a plugin in the Claude marketplace, works with your own media either as a photo you upload or as one picked from your Picsart Drive.

The listing illustrates this under "Use Your Own Media" with the sample prompt "Upload a photo or pick one from my Picsart Drive and put it in a heart-shaped frame." For a photo on your laptop, the upload route is the one that applies. The framed result is an editable scene, and it can be saved to your Picsart Drive afterward.